**A 404 when reading a Claude Tag Bundle's attachment**

Two situations are documented to produce a 404 when reading a single attachment of a Claude Tag Bundle to a Slack channel or workspace. In the first, the `target_id` belongs to a different Bundle than the `bundle_id` in the path. In the second, the attachment has been detached. Such an attachment is called a Bundle Target, and the beta Claude Tag API reads one with Get Bundle Target.

```http
GET /v1/organizations/claude_tag/bundles/{bundle_id}/targets/{target_id}
```